**Q: What sections does a Common Room contact profile from Claude have, and in what order?**

The contact-research skill in the partner-built Common Room plugin (`anthropics/knowledge-work-plugins` repository) gives Claude a template headed "[Contact Name] — Profile". Its sections run in this order: Overview, Details, Scores, Recent Activity, Website Visits, Spark Profile, Segments, Account Context and Conversation Starters. Five of them carry a condition in the template. Scores appears if scores were returned, Recent Activity if activity was returned, Website Visits if visit data exists, Spark Profile if Spark data is non-null, and Segments if segments were returned. Spark is Common Room's research on a contact's background, influence signals and persona, and Segments lists the names of the segments the contact belongs to.